**I made a ZIP of my custom skill for Claude a while ago and honestly can't remember whether I did it right. Is there a quick way to look inside without unpacking everything?**

List the archive's contents:

```bash
unzip -l my-skill.zip
```

Look at how `SKILL.md`, the skill's required instruction file, shows up in the listing. A correctly packaged skill shows it with the folder prefix, as `my-skill/SKILL.md`. When the entry is a bare `SKILL.md` with no `my-skill/` in front, the files inside the folder were compressed rather than the folder. Fix that by going to the parent folder and zipping again, for example with `zip -r my-skill.zip my-skill/`, so the skill directory lands at the top level.